**Do I resend the whole conversation on each turn in Claude Managed Agents?**

No. Resending is the Messages API pattern, where you maintain the history array and pass it back on every turn. In Claude Managed Agents (beta), the session stores history server-side. Your code sends events to the session and receives events from it.

In Python, a new user turn is a `user.message` event carrying only the new content:

```python
client.beta.sessions.events.send(
    session.id,
    events=[{"type": "user.message", "content": [{"type": "text", "text": task}]}],
)
```

Here `session` comes from `client.beta.sessions.create()`, and `task` is your text. You receive events through `client.beta.sessions.events.stream(session.id)`. Since sessions are stateful resources, the stored transcript persists until you delete it.